Raising the advisor's output cap on the fifth request of a Messages API conversation looks harmless, yet it can bring a 400 error when the history holds thinking blocks and the executor model runs the prefix check. The cause is that existing thinking blocks become invalid whenever the tool list changes. For the beta advisor tool, a new `max_tokens`, a new `max_uses`, a different advisor `model`, a changed `caching` value and removal of the tool all have this effect, because each is an edit to `tools`.